A platform engineer at a logistics firm is writing typed models for her team's admin tooling. Her organization already sends tracing data from the Claude API to its observability system, and she wants to know which type describes how that tracing feed is set up.

The type is `BetaTelemetryDestinationTraces`. In the Claude API's beta Telemetry Destinations endpoints, a telemetry destination is an OpenTelemetry destination registered for an organization, and `BetaTelemetryDestinationTraces` is the object that holds a destination's settings for the traces it receives. A separate type, `BetaTelemetryDestinationTracesParams`, describes those settings as a create or update request sets them, so her tooling needs both types.

To read a destination's configuration, along with its state and most recent delivery results, she calls:

```
GET /v1/organizations/telemetry_destinations/{destination_id}
```